**`container_upload`**

`container_upload` is one of the content block types that can appear in the `content` array of a Claude Messages API (`POST /v1/messages`) response. It is the response model for a file uploaded to the container, which container tools such as code execution use. Apart from `type`, its single field is `file_id`, a string.

```json
{"type": "container_upload", "file_id": "..."}
```